Sketching the backend for a car dealership's showroom tablet, a developer draws a second streaming connection and some glue code. The plan is to switch over to a backup model if a safety classifier stops Claude's reply midway.

Claude Platform's two fallback options make that extra connection unnecessary. After a streaming refusal, server-side fallback retries on another model inside the Claude API, and client-side fallback retries in the SDK. Either way, the second model's events are added to the stream that is already open, so the tablet's existing reader keeps receiving them.

One model behaves differently. Claude Haiku 5.5 offers no server-side fallback, and client-side fallback on it retries only some refusals in a stream. If the dealership picks Claude Haiku 5.5, the handler has to expect streams that still end with `stop_reason` `"refusal"` and replace the partial text with a message.